**Q: My remote MCP server is live. I heard Anthropic has some kind of public listing that servers can be submitted to. Is that true?**

Yes. There is a public connector directory, and Anthropic maintains a submission guide for getting listed in it. The `build-mcp-server` skill in Anthropic's `mcp-server-dev` plugin names the connector directory in its table on connecting users to a deployed remote streamable-HTTP MCP server. The other entries in that table let users add the server's URL directly: in Claude Code with `claude mcp add --transport http <name> <url>`, and in Claude Desktop or Claude.ai through Settings → Connectors → Add custom connector. For a directory listing, the submission guide is the document to consult.